**Could a routing bug send our MCP requests to some other company?**

That's my main worry about a Claude Enterprise MCP tunnel. What does its encryption really guarantee?

**Answer:** A routing fault can't deliver your request to another customer's proxy; the tunnel's TLS session prevents that. The session covers exactly one hop, from Anthropic to your proxy, which carries the MCP requests and the credentials in them. On that hop, a system that only forwards or logs traffic, such as Anthropic's content delivery network (CDN), can't read the requests or their credentials.

There are limits. A system between Anthropic and your proxy can still drop traffic. The session also doesn't cover the other two hops: member's app to Anthropic, where the CDN can read tool data, and proxy to MCP server.